Facilitator and Maintainer are the two roles in a Model Context Protocol (MCP) Interest Group under SEP-1302, a proposal created on 2025-08-05. A Facilitator holds an informal role, responsible for shepherding or speaking for the group. A Maintainer is an official representative from the MCP steering group, and not every group is required to have one. Those holding these roles are responsible for organizing the Interest Group so that it meets its expectations.